Claude Tag puts Claude into Slack as a teammate. The interaction follows Slack's usual pattern: a person mentions Claude in a channel, and Claude posts its answer in the thread. Claude Tag keeps settings for Slack workspaces and channels, such as instructions and whether Claude is on. Claude Enterprise organizations can change and audit those settings from their own systems with the Claude Tag API, which is in beta.